**Routing question from someone building an API client:** My endpoint map for the Claude Files API, which I use with Managed Agents, has `/v1/files/{id}` in it twice. Is that a copy-paste slip?

**Response:** Both rows are correct. The path is shared, and the HTTP method decides which operation runs. A `GET` on `/v1/files/{id}` returns the metadata of that file, while a `DELETE` on the same path removes the file. The TypeScript SDK gives each one its own method under the beta namespace:

```ts
await client.beta.files.retrieveMetadata(id); // GET /v1/files/{id}
await client.beta.files.delete(id);           // DELETE /v1/files/{id}
```

Key your map on method plus path so that the two don't collide. Downloading the file's contents is a third operation with its own path, `GET /v1/files/{id}/content`.